Nothing gets executed by Claude itself, whether the job is an HTTP call or a web search. The model states what it wants done in structured form, and someone else does it: the application's code in some cases, Anthropic's servers in others. Where the code is the application's, Claude asks, the application executes and reports back, and Claude continues. Keeping those round trips going is the application's job, and on the Claude API this cycle is called the agentic loop.